**Network events tab (Claude Tag Activity page)**

The **Network events** tab provides an hourly JSON export of the outbound requests Claude made through Agent Proxy, the proxy that carries those requests for Claude Tag. Select a date and hour to download the export. The tab is on the Activity page, which opens for Owners of the Claude organization. The export is best effort: some Git and MCP traffic isn't included, and a request can go through without an entry. A missing entry therefore doesn't show that Claude didn't make the request.